One Google Cloud invoice, usage drawn from the team's Google Cloud commitment, and the team's existing Google Cloud IAM credentials: these are the billing and access arrangements Anthropic describes for using the Claude Platform on Google Cloud. Getting started this way was also listed as a topic of the webinar that Anthropic and Google Cloud scheduled for November 17, 2026. The arrangements apply to the offering named Claude Models on Google Cloud (Anthropic managed), which Anthropic operates.